**Asked for an answer although spending hit its cap**

A session that has reached its cap can still ask you to answer a tool call. In Claude Managed Agents (beta) with async tools, the thread then idles with `requires_action`, and your answer leads either to the script carrying on or to the server ending it. The server ends certain scripts on its own at this point, too. Don't expect a message accepted just before the cap to be read soon: it's held at least until the budget is raised or removed. The final idle reason, sent once every script is gone, is `budget_reached`.